**Problem: py-spiffe gets no JWT-SVID in a debug container**

**Context.** A Python service in Kubernetes calls the Claude API through Workload Identity Federation, using a token provider that fetches a JWT-SVID (a short-lived token carrying the SPIFFE ID) from the Idira Secure Workload Access (SWA) Agent. Calls return `401` `authentication_error`, and the Claude Console's Authentication events tab gives the reason `match_subject_prefix`. To see the token's `sub` claim, an engineer attaches a debug container, sets `SPIFFE_ENDPOINT_SOCKET`, and runs:

```python
import base64, json
from spiffe import JwtSource

with JwtSource() as source:
    svid = source.fetch_svid(audience={"https://api.anthropic.com"})
payload = svid.token.split(".")[1]
claims = json.loads(base64.urlsafe_b64decode(payload + "=" * (-len(payload) % 4)))
print(claims["iss"], claims["sub"], claims["aud"], claims["exp"] - claims["iat"])
```

No token comes back.

**Cause.** SWA doesn't issue a JWT-SVID to a debug container or host shell that the node group's policy doesn't match.

**Remedy.** Run the script where the workload runs. In Kubernetes, use `kubectl exec` in the application container. For VMs and bare metal, run it as the workload's user.

**When that container can't run Python.** Make a test call and read the claims on the Authentication events tab, which also lists the workload's exchanges. A web-based decoder is not an acceptable substitute: the JWT-SVID is a live credential.

**Acting on `sub`.** If the value is the SPIFFE ID of your workload or its spiffe-helper (the tool that writes the token to a file), update the rule's `subject_prefix` to match it. A workload's own ID can differ from spiffe-helper's, and with a token provider the rule must match the workload's.